How do old ERP rules get removed in the Tres Finance skill?

The tres-erp-rule-suggestions skill in the TRES Finance plugin for Claude Code can delete existing rules before applying new ones, working through the tres-finance MCP server. Claude fetches the current rules with `erp { customRules }`, where each rule has an `identifier` field. For each rule to be deleted, it calls this mutation with that rule's identifier in place of `rule_id`:

```graphql
mutation { deleteRule(identifier: "rule_id") { status } }
```

The skill requires Claude to confirm with the user before deleting.